**Timeline: How Step 3 of the clinical-trial-protocol Skill Finishes**

The clinical-trial-protocol skill in Anthropic's anthropics/healthcare repository drafts a trial protocol in steps and keeps its working files in a `waypoints/` folder. Step 3, "Clinical Protocol Intervention Details," tells Claude to close out its work in this order.

**First, the content is written.** Claude generates Section 6 (study intervention) and then Section 7 (discontinuation and withdrawal). Both go into a new file, `waypoints/03_protocol_intervention.md`, which holds those two sections only and runs about 1,200 lines. Claude then confirms that the file was created.

**Second, the tracking file changes.** In `waypoints/02_protocol_metadata.json`, Claude sets `step_3_status` to "completed", sets `protocol_status` to "intervention_complete", adds to the `sections_completed` array, and updates the notes.

**Third, the user sees a concise summary.** It gives the intervention name, the protocol version and date, the Step 3 completion status, the sections completed, the size of the updated file and a DRAFT disclaimer. It ends with next steps, which are to review the intervention details and continue to the fourth step for assessments and statistics. The example output opens this way:

```
✅ Step 3: Intervention Details - COMPLETED

Intervention: [Name]
Protocol: Version 1.0 Draft (2025-12-03)
```

**Later, Step 4 handles two remaining files.** Step 3 leaves `waypoints/intervention_metadata.json` unchanged, and that file is updated after Step 4 completes. The combined `waypoints/02_protocol_draft.md` is created by Step 4's concatenation, so Step 3 does not write it.